Two scripts at a podcast-hosting company register storage buckets with Anthropic, one in Python and one in Rust. When a request is refused, the Python log shows a reason, while the Rust log shows nothing the team can act on, and they have been searching the Rust message string for clues.

Both scripts call the Claude Admin API for customer-owned storage, the part of Enterprise Frontier Safeguards (EFS, in beta) that holds Sealed Safety Data in a bucket the customer owns. In the Python, TypeScript, C#, Go, Java, PHP and Ruby SDKs, a refused call fails with an error whose text contains the full response body, and the reason sits at `error.details.error_code`.

The Rust SDK differs: the body is absent from the error's text. The Rust script should call `error_code()` on the API error to get the same value.